Suppose a developer wants each hour's highest per-minute count of uncached input tokens next to the input tokens per minute limit now in force on the Claude API. One chart in the Claude Console shows both for a given rate limit, for example per model, and adds the share of input tokens served from the cache, called the cache rate. It appears on the Usage page under the title **Rate Limit - Input Tokens**.